**Q: I assumed the Fibery plugin is only for the initial setup, and that Claude has nothing to do with the data after that. True?**

That assumption is mistaken. The Fibery plugin's listing in the Claude marketplace describes several things Claude can do with the data already in a Fibery workspace. Claude can draft release notes from what shipped that month, and it can write a client update based on open tasks. It can also turn meeting notes into assigned tasks or update a hundred records at once. These examples include both writing documents from Fibery data and changing the data itself, so the plugin's role continues after the workspace is built.